The prerequisites for Claude Code on Google Cloud's Agent Platform (formerly Vertex AI) come to five items, all to be in place before configuration begins:

* A Google Cloud Platform (GCP) account with billing enabled
* A GCP project in which the Agent Platform API is enabled
* Access to the Claude models that will be used, for example Claude Sonnet 4.6
* The Google Cloud SDK, `gcloud`, installed and configured
* Quota allocated in the GCP region that will be used